Telling Claude exactly what a workbook should hold can be done sheet by sheet: state how many sheets there are, give each a name, list its rows or metrics, and name the formulas (SUM, AVERAGE, MAX), the formatting (currency formats, bold headers, borders) and the chart, such as a bar chart of quarterly revenue. A Claude Cookbook notebook on financial applications (October 15, 2025, Python, `claude-sonnet-5-5`) writes its two-sheet request for the Excel Skill, `xlsx`, this way.

```text
Sheet 2 - "Key Metrics":
Create a metrics dashboard with:
- Total Revenue 2024: SUM of all quarters
- Average Quarterly Revenue: AVERAGE formula
- Best Quarter: MAX formula to identify
Apply professional formatting with borders, bold headers, and currency formats.
```